While building an internal cleanup tool, a backend developer wonders how to tell the Claude API which spending cap to drop. His first draft passes a member's email address, and he is unsure that this is what the API wants. It is not. The Delete Spend Limit endpoint, one of the beta organization endpoints, identifies its target by a single path parameter, `spend_limit_id`, a string holding the ID of the Spend Limit. The ID goes at the end of the URL:

```
DELETE /v1/organizations/spend_limits/{spend_limit_id}
```

His tool therefore needs the limit's own ID for each deletion. That ID has to point at something deletable: a per-user override in a Claude Enterprise organization, or an organization or workspace limit in a Claude Console organization, where deletion through the API is in an early access preview and the `usage_tier` limit is excluded.